A small design studio has hired Maribel, a freelance DevOps contractor, to tidy its Terraform code. She needs to look up a skill that the studio's own staff wrote, and she wants Anthropic's skills kept out of the lookup.

In the Anthropic Terraform provider (`anthropics/anthropic`, a public beta), the `anthropic_skill` data source reads a skill and accepts an optional nested filter called `find_one_by`. That filter has a single attribute, `source`, an optional String that limits skills by their origin. When it is provided, only skills from the specified source are returned. The value `"custom"` returns only user-created skills, and `"anthropic"` returns only Anthropic-created skills. Since the studio's staff wrote the skill, Maribel chooses the first:

```hcl
data "anthropic_skill" "studio" {
  find_one_by = {
    source = "custom"
  }
}
```

To look among the skills that Anthropic created, she would change the value to `"anthropic"`.